# Delete or archive? A guide to Bedrock resources in the Anthropic Go SDK

Cleanup code for the beta `client.Beta.Bedrock` namespace of the Anthropic Go SDK has to match the methods that each resource has. Sessions and memory stores offer both `Delete` and `Archive`. Agents and session threads offer only `Archive`.

**For an agent, use `Archive`.** The methods of `client.Beta.Bedrock.Agents` are `New`, `Get`, `Update`, `List` and `Archive`. Call `Archive(ctx, agentID, body)` with an `anthropic.BetaBedrockAgentArchiveParams`; it sends POST /v1/agents/{agent_id}/archive and returns `*anthropic.BetaManagedAgentsBedrockAgent`.

**For a session, choose either.** `Sessions.Delete` takes `anthropic.BetaBedrockSessionDeleteParams`, sends DELETE /v1/sessions/{session_id}, and returns `*anthropic.BetaManagedAgentsDeletedSession`. `Sessions.Archive` takes `anthropic.BetaBedrockSessionArchiveParams`, sends POST /v1/sessions/{session_id}/archive, and returns `*anthropic.BetaManagedAgentsBedrockSession`.

**For a thread, use `Archive`.** `Sessions.Threads` has `Get`, `List` and `Archive`, and lacks `New`, `Update` and `Delete`. Its `Archive` calls POST /v1/sessions/{session_id}/threads/{thread_id}/archive, takes `threadID` as the only positional ID, and returns `*anthropic.BetaManagedAgentsBedrockSessionThread`.

**For a memory store, choose either.** `MemoryStores.Delete` takes `anthropic.BetaBedrockMemoryStoreDeleteParams`, sends DELETE /v1/memory_stores/{memory_store_id}, and returns `*anthropic.BetaManagedAgentsDeletedMemoryStore`. `MemoryStores.Archive` sends POST /v1/memory_stores/{memory_store_id}/archive and returns `*anthropic.BetaManagedAgentsBedrockMemoryStore`, the same type that `New`, `Get` and `Update` return.

| Resource | `Delete` | `Archive` |
|---|---|---|
| `Agents` | no | yes |
| `Sessions` | yes | yes |
| `Sessions.Threads` | no | yes |
| `MemoryStores` | yes | yes |

The return types follow one pattern: `Archive` gives back the resource's own type, and `Delete` gives back a `BetaManagedAgentsDeleted...` type with no `Bedrock` in its name.